**A teammate mentioned a `session_request` output for Managed Agents. Where does that come from, and how do I use it?**

It comes from an example in the `anthropics/terraform-provider-anthropic` GitHub repository, in the `examples/managed-agents/coding-agent` directory. That configuration renders the whole request body for a session as one output named `session_request`. Print it like this:

```bash
terraform output -raw session_request
```

The printed body is what you pass to the SDK's method for creating a session. The example defines this output in its own configuration, so look there to see how it's built. The handoff is needed because sessions aren't resources in the Anthropic Terraform provider.